On Monday, a front-end developer told a thread to stop editing the generated API client by hand. On Wednesday a different thread did the same thing, and he had to explain it again.

In Claude Code Projects (public beta), Claude starts a thread for each task, and project memory, the notes Claude keeps about the project, carries lessons between them. When he corrects a thread, he should also tell Claude to remember the correction:

```text
Don't edit the generated client by hand. Remember this for the project.
```

The correction goes into project memory, and later cloud threads start with it. He can read what was saved in **Project settings > Memory**. Memory must be on in claude.ai for Claude to save and read these notes, and threads running on his computer through Remote Control start without the memory files loaded.